A consultant installs scheduling agents for three independent theaters, and each theater guards its model proxy in its own way. One issues a permanent key, one runs on Azure, and one hands out tokens that expire quickly. On a self-hosted Claude Managed Agents server with `inference.provider: gateway`, the required `inference.credentials.supplier` setting covers all three, and every value brings its own required companions.

| Theater's setup | Supplier | Also required |
| --- | --- | --- |
| One long-lived key | `env` | `inference.credentials.env.var` |
| Microsoft Entra ID tokens issued to the server's own Azure identity | `azure` | `inference.credentials.azure.scope` |
| Short-lived tokens | `oauth_exchange` | `inference.credentials.assertion.url` and `inference.credentials.assertion.auth.type` |

For the third theater, the assertion URL is an HTTP callback that returns a signed assertion, and the auth type (`mtls` or `bearer_file`) says how the server authenticates to that callback. The supplier has no default, so each installation must choose one.